Anthropic's Claude Code webinar series carries the headline "From manual coding to multi-agent orchestration" and is meant for users at any stage. Its scope runs across three levels. Newcomers can get started with Claude Code in an hour, teams can scale up with agentic coding patterns, and organizations can learn what an advanced Claude Code implementation could look like for them.